The owner of an inventory service trusts a header that reports the caller's network address. Now agent traffic will arrive through a proxy, and she asks whether an agent could lie about where it is calling from.

The proxy is built on the Claude Tag Custom Gateway sample (GitHub repository anthropics/claude-tag-wif-gateway-sample), which forwards request headers only from an allowlist: `Accept`, `Accept-Language` and `Content-Type`. Caller-supplied trust context such as `X-Forwarded-For`, `X-Real-IP` and `Forwarded` is dropped. Otherwise those headers would arrive on the gateway's credentialed connection and let an authorized agent spoof its network identity to her service.

The gateway also replaces the `Authorization` header with the downstream credential. As a result, the Claude Tag identity token that Anthropic attached to the request is never forwarded to her service.